**Q: My MCP client reads `serverInfo` from the top level of `DiscoverResult`. Is that still the right place to find the server's identity?**

That field was removed. After SEP-2575 ("Make MCP Stateless") became Final, PR #3002 dropped the top-level `DiscoverResult.serverInfo` field from the Model Context Protocol specification to avoid having duplicate representations. The same PR introduced a key in the result's `_meta` instead:

```
io.modelcontextprotocol/serverInfo
```

Update your client to read server identity from there. The metadata is optional: servers SHOULD include it on every result unless they are specifically configured not to do so. That means it is expected on results in general, not only on the discovery result, and that your client can meet results where it is absent. The current MCP specification has the authoritative definition.